**Do `class_uid` and `category_uid` change depending on whether an attestation was created, cleared or lapsed?**

They stay fixed. Each OCSF (Open Cybersecurity Schema Framework) 1.6.0 event that you build from an `org_security_control_attestation_updated` activity, a Security posture activity in the Compliance API, carries `class_uid` `3004` (Entity Management) and `category_uid` `3` (Identity & Access Management). The activity's `action` affects `activity_id` and, through it, `type_uid`. An `attested` activity produces these top-level values:

```json
{
  "class_uid": 3004,
  "category_uid": 3,
  "activity_id": 1,
  "type_uid": 300401,
  "severity_id": 1
}
```

For a `cleared` activity, the class and category remain `3004` and `3`, while `activity_id` becomes `4` and `type_uid` becomes `300404`.